The Claude for Manufacturing plugin's shared reply rules, `shared/replies.md`, handle the case of a system that the plant profile lists as `live` but that turns out not to be live in the current session. Claude is told to do two things. It says the system is not live right now, and it gives that system's setup row, word for word, from this file:

```
../skills/custom-connector/reference/known-systems.md
```

This differs from a system listed as `file`, for which setup steps are given only if the person asks how to connect it.